**Drill: can your on-call staff stop an agent once IP allowlisting is on? (Claude Managed Agents)**

Stopping an agent on Claude Managed Agents (beta) takes requests from your own side. IP allowlisting, also in beta and available for Managed Agents only on the first-party Claude API, rejects requests to covered endpoints from unlisted addresses. Rehearse the two together on paper before the list is saved.

**Step 1: write down the stop procedure.**

- Send `user.interrupt` alone.
- For a scheduled agent, pause the deployment, or archive it to end the schedule permanently.
- Rotate any key that might be exposed, at the service that issued it.
- Send a `user.message` asking the agent to stop open workflow runs, after checking which tool calls need canceling first.
- Wait for `idle`, then archive the session to retain its history, or delete it once the history is not needed.

**Step 2: note who performs each action, and from which network.** People and scripts at an unlisted address cannot interrupt a session, so it keeps running. An engineer on a home or mobile connection is a particular risk, because those addresses can change without notice.

**Step 3: add the machines that keep sessions moving.** Sessions waiting on tool results or approvals stay paused if the servers sending them are missing. Omitting self-hosted sandbox workers, or the sandboxes they launch, can leave sessions queued or stalled.

**Step 4: widen the inventory to the whole organization.** The list is organization-wide, and an omitted address loses both the covered endpoints and the Claude Console. Record the public IPv4 and IPv6 addresses or ranges that traffic leaves from on every network in use.

**Step 5: save once.** An organization admin enters all the addresses before saving the allowlist.